**Which setups deliver conversation content to Anthropic?**

Conversations from Claude Desktop on third-party (3P) go to Anthropic under certain provider choices, and turning off telemetry or other connections in managed configuration doesn't change that. Using AWS or Google Cloud is not enough to tell which data path applies; the specific offering matters. Anthropic receives the conversations when the configured provider is Claude Models on Google Cloud (Anthropic managed), Claude Platform on AWS, or the Claude API.